Source tags in the memo produced by subpoena-triage, a skill in Anthropic's claude-for-legal litigation-legal plugin, are bracketed labels attached to each citation to show where it came from. The memo template gives two examples:

```
[Westlaw]
[web search — verify]
```

According to the template, a tag containing `verify` signals a higher risk that the citation is fabricated, so those cites should be checked first.